**A computer-use agent that mostly takes routine steps but must not pick the wrong approach**

Picture an agent that operates a computer over a long session. Nearly every step is routine, yet success hinges on the overall strategy. Coding agents and multistep research pipelines share this shape. One answer is to let a quick, cheaper Claude model handle the steps and give it a way to ask a more intelligent model for strategic guidance while it is still generating. Claude Platform offers this as the advisor tool (beta), which calls the working model the executor and the consulted model the advisor.